Handed a long list of companies, a new rep at a fintech firm can research only a few per day and has no idea which to approach first. John Albert, a business development rep at Anthropic, said in an August 7, 2026 article that he works upwards of a hundred accounts at any given time, on average, and covers them with a Claude skill that runs overnight as a scheduled task. The skill prospects across his entire book and observes each account's current state: who the team is in touch with, how the account uses Claude today, and what signals are relevant. When Albert opens Claude in the morning, every account has three things waiting: a brief, a score, and an outbound play.